**Q: I'm writing a helper that builds the `thinking` parameter for the Claude API. For the "off" case, which fields should it emit?**

Only `type`. Whether the value is `"disabled"` or `"between_tools"`, the object must hold nothing else:

```json
{"type": "disabled"}
```

```json
{"type": "between_tools"}
```

If the helper also emits `display`, `budget_tokens`, or `block_binding` in that case, the request fails with a 400 `invalid_request_error`. Build the off case as a fresh object instead of overwriting `type` on one that already has those keys. The helper also needs to pick the value by model: Claude Sonnet 5.5 is the only model that accepts `"between_tools"`, while Claude Opus 5 and Claude Haiku 5.5 take `"disabled"`, each at `high` effort or lower.